A project-management bot on Claude Managed Agents reaches a customer's issue tracker through an MCP server that uses OAuth. The team learns about broken logins only when customers complain, and wants on-call staff alerted first.

The webhook type `vault_credential.refresh_failed` fires when an MCP OAuth credential stored in a vault fails to refresh. Subscribe an HTTPS endpoint to it in Console under Manage -> Webhooks; an event emitted before you subscribe is never delivered. In a Python Flask handler, `client.beta.webhooks.unwrap()` verifies the signature over the raw body and returns the event. Here `alert_oncall` is your own function:

```python
event = client.beta.webhooks.unwrap(
    request.get_data(as_text=True),
    headers=dict(request.headers),
)
data = event.data
match data.type:
    case "vault_credential.refresh_failed":
        alert_oncall(data.vault_credential_id)
```

The field `data.vault_credential_id` identifies the credential that failed. Return any 2xx status to acknowledge the delivery.